**Connectors that come pre-enabled in new Claude organizations**

*Q: We just created a Claude organization and Slack and Gmail are already listed as connectors. Nobody added them. Is something wrong, and can I take them out?*

Nothing is wrong. Many new organizations on Team and Enterprise plans begin with some connectors already enabled, among them Slack, Gmail, Google Calendar and Google Drive. HIPAA-ready organizations and K-12 education organizations don't start with these.

An enabled connector is only available to the team. It doesn't automatically give anyone access, and each person still authenticates individually before using it.

To see the full list for your organization, or to remove a connector you don't want, go to Organization settings > Connectors.